executive-board-update-deck is a skill included in Presentations & Slides Design - Automations.app, a plugin in the Claude marketplace. The plugin's listing says the skill prepares concise presentations for executive and board reviews. Those decks carry three kinds of content named in the description: decision-focused metrics, risks and follow-through.